**Q: What's a Bedrock API key, and if I give one to Claude Code, does it work for my other AWS services too?**

An Amazon Bedrock API key is a bearer token that Claude Code can authenticate with instead of AWS credentials. It works only for Amazon Bedrock, so it won't authenticate to your other AWS services.

The key is one of the credential methods in the manual setup for Claude Code on Amazon Bedrock, alongside `aws configure`, access key environment variables, an SSO profile, and AWS Management Console credentials. The login wizard offers it as well: when asked how you authenticate to AWS, choose the Amazon Bedrock API key.